**Choosing a `trigger` value below the 150,000 default**

`trigger` controls when compaction at a token threshold happens, and it defaults to 150,000. For Claude Haiku 5.5 on the Messages API that is too high, because prompts over 100,000 tokens make the whole request cost 5 times as much. Take 100,000, subtract the largest amount your prompt grows between requests, and set `trigger` a little under the result. In Anthropic's test with 10,000-token turns, 90,000 cost 70% less per request than the default.